**Where is the screen for deleting an old Admin API key?**

*Hi, first week as a Claude Enterprise admin! I've swapped our integrations onto new keys and now I'm hunting through claude.ai for where to get rid of the old ones.*

Two places will do it. In claude.ai, open **Organization settings**, choose **API**, and find the **Keys** section of that API settings page. Its direct address is https://claude.ai/admin-settings/api-access. The alternative is the API keys page on admin.claude.com, at https://admin.claude.com/api-keys.

You're doing things in the right order, as deletion follows creating replacements and switching integrations. Finish the job, too: a key created in claude.ai doesn't expire, and its secret keeps working for anyone with a copy, even after the key's creator has left the organization.